**Carrying taxonomy and instructions from quarter to quarter**

Someone who clusters customer call transcripts into themes each quarter in Claude Cowork will want the same theme taxonomy, instructions and memory available every time the work comes round. The way to keep them attached is to take the folder that holds the transcripts and create a Cowork project from it.